Years of launches have left a mobile game studio's codebase full of conditional branches for features that finished rolling out long ago. A maintainer there is asked to clear them out but fears breaking the game if the switch disappears while the code still refers to it. His studio manages these switches, called feature flags, in GrowthBook. The GrowthBook Skills plugin from the Claude plugin marketplace has a skill for the job. Its listing says it can safely archive or delete stale flags with automated code-reference inlining, so the places in code that reference a flag are handled as part of the removal. Archiving and deleting are both offered. After configuring his GrowthBook API credentials with `/growthbook:gb-setup`, he runs the command meant for safely removing stale flags:

```
/growthbook:flag-cleanup
```